A travel itinerary generator made one call to Claude, but its log shows three outgoing entries for it. The developer suspects that her logging function was registered three times, or that the app has a duplicate-submit bug.

Her function is registered as middleware in the Anthropic SDK, meaning code that the SDK runs around the HTTP send. Middleware runs on each attempt to send a request. When the SDK retries automatically, the retry passes through every middleware again, so a first attempt plus two retries produces three entries from a single API call.

The same holds for timing: a timing middleware records one duration for each attempt. If she wants one line or one duration for the whole API call, she can put that measurement in her own code around `client.messages.create(...)` (Python SDK), because the SDK returns the result to her code only after the last attempt.